**Ops here. What permissions and mount flags does the download folder for Claude's browser toolset need?**

Create the directory yourself with mode `0700`, and mount it with `noexec,nosuid,nodev`. This is the setup for the beta browser toolset in the Python and TypeScript SDKs, where the folder is the one you pass to the file policy as `download_dir` (TypeScript: `downloadDir`), for example `/task/downloads`.

Pass one related rule to whoever writes the driver, the code that operates the browser. When a download fails, the driver should fill the `error` field of the `download_failed` state change with a fixed phrase. Copying in an exception's text is risky because it can contain the path or the URL.